**Do I have to convert my agent's schedule to UTC?**

*Every scheduler I've used wanted UTC. My team is in New York and wants the Claude Managed Agents job at 8 PM on Fridays.*

No conversion is needed. In a Managed Agents scheduled deployment (beta, `managed-agents-2026-04-01`), the `schedule` object has `"type": "cron"` and pairs a cron `expression` with an IANA `timezone`, so you write local time and name the zone:

```json
"schedule": {
  "type": "cron",
  "expression": "0 20 * * 5",
  "timezone": "America/New_York"
}
```

One minute is the finest granularity the schedule supports. Matching uses literal wall-clock time, so a local time that doesn't exist on a spring-forward day is skipped, and one that occurs twice on a fall-back day fires twice.